**Archive Tunnel Certificate**

Archive Tunnel Certificate is the Tunnels API operation from Anthropic that archives one certificate of a tunnel. It uses POST, and its path is the certificate's own path followed by `/archive`, with `{tunnel_id}` naming the tunnel and `{certificate_id}` naming the certificate. The Tunnels API is in research preview, requires the beta header below, and may change without a deprecation period.

```http
POST /v1/tunnels/{tunnel_id}/certificates/{certificate_id}/archive
anthropic-beta: mcp-tunnels-2026-06-22
```